When reviewing C# code that declares tool search for the Claude API, check that the tool object states its type explicitly, since the SDK requires the caller to assign it. Tool search uses the non-beta endpoint, and the tool is constructed inside a `ToolUnion`. A correct declaration repeats the same long name three times: as the class `ToolSearchToolRegex20251119`, in `ToolSearchToolRegex20251119Type`, and as the member assigned to `Type`.

```csharp
Tools = [new ToolUnion(new ToolSearchToolRegex20251119 { Type = ToolSearchToolRegex20251119Type.ToolSearchToolRegex20251119 })]
```